Comparing the cost and token usage of all the Claude Managed Agents (beta) sessions in a workspace takes one list in the Claude Console. That list also names each session's agent and creator and shows its status and creation time. It lives on the Sessions page, reached at `platform.claude.com/sessions`. From there, choosing a session brings up the session viewer for it. That viewer is restricted to the Developer and Admin roles.